**Warnings and file paths in a Claude Code skill's rendered prompt**

Two things can show up unexpectedly where a Claude Code skill was meant to hold command output. Warning or diagnostic lines appear because, under the default `bash` shell, the stderr stream is folded into stdout before insertion. A file path with a brief preview appears when a command such as `` !`gh pr diff` `` prints more than the Bash tool's inline ceiling allows; Claude Code supplies the path instead of cutting the text short. Both follow from the output handling of dynamic context injection.